**`Client does not support tool capability`**

`Client does not support tool capability` is an error that the MCP Apps SDK (`@modelcontextprotocol/ext-apps`) throws on an `App` instance that declared no `tools` capability. Two actions in an MCP App view's script trigger it on such an instance: calling `app.registerTool` for the first time after `connect()`, and setting `onlisttools` or `oncalltool`. The complete message ends with either `(required for tools/call)` or `(required for tools/list)`.